A cloud architect at a manufacturing firm is wiring an agent to an outside service and wants to know what decides which information travels out of the company's Azure setup. For Claude in Microsoft Foundry hosted on Azure, the MCP connector is the integration through which an agent calls an external tool. Its scoping controls what data leaves the customer's Azure environment, so the scope is the setting the architect needs to examine. The on-demand webinar "Claude in Microsoft Foundry: Tool Integrations in Practice" covers how that scoping works. The same session includes a build in which an agent calls an external tool through the MCP connector, along with setup checks for the connector and four other tools: tool search, web search, web fetch, and structured outputs.